Tunde has just launched a bike repair service for offices. He finishes his first sales call and wants the notes saved, though his customer database holds no people and no sales yet. Where can the notes go?

When the CRM is empty, the `crm-autopilot` skill in Anthropic's small-business plugin has Claude say that it looks brand new and offer the owner a choice. One option keeps the call log in the spreadsheet CRM until the real one is populated. The other, available on HubSpot, starts HubSpot's own setup. The skill's gotchas reference gives this wording:

> Your CRM has no contacts or deals yet — it looks brand new. I can keep this call log in the spreadsheet CRM until it is populated (on HubSpot, I can also start its own setup). Which?

Asking keeps the CRM from being seeded by a logging run instead of the owner's own setup.